Approving a permission prompt in under 5 seconds makes floating hearts appear on Anthropic's example desk pet; the claude-desktop-buddy firmware calls that state `heart`. Shaking the M5StickC Plus on which the pet runs has a different effect: the pet gets spiral eyes and wobbles, and that state is named `dizzy`. They are two of the seven states of this device, which pairs with the Claude desktop apps over BLE.